Logs from a marina-booking product are hard to read because nobody agreed on names for the stages in which a marina takes over its own Claude costs. The developer wants one log event per stage, in order.

The process is Linked billing, a feature of Claude Platform OAuth, and it runs like this:

1. A marina employee clicks the "Link your Claude organization" button in the product.
2. The back end redirects the browser to Claude's approval page on `auth.claude.com`.
3. The employee signs in and approves the app, which requires the Admin or Billing role in the marina's organization.
4. The browser is redirected back and delivers a one-time code to the back end.
5. The back end exchanges that code for the connection ID and OAuth tokens.

Claude Platform OAuth is in beta, so this behavior can change and might not suit production use.